Before any new credential feature reaches a single user, Anthropic red-teams it on an isolated rig. The company has also mapped threats for the entire system, in a threat model spanning the repositories and trust boundaries involved, and had red teams probe three failure types: leaking information, acting without approval, and following malicious prompts. All of this work concerns Claude Duet, Anthropic's agent that acts across a user's accounts.